**I thought an exception in my tool would kill the whole Claude tool loop. Mine kept going. How would I even spot the failure?**

The loop carries on by design. When a function run by the Claude Python SDK tool runner (`client.beta.messages.tool_runner()`) raises, the error text becomes the tool result and the loop continues with it.

The failure is visible in your OpenTelemetry trace on the tool's own span. For a tool named `get_weather`, the span `anthropic.custom_tool_use get_weather` gets status ERROR and the attribute `error.type=tool_error`. Search your backend for that attribute value to find failed executions, and use the span name to see which tool raised. SDK tracing is still in beta, so span names and attributes can change between versions.